**Implied Growth Check and Market Cap Reasonableness**

The Implied Growth Check, one of the Task 3 sanity checks in the initiating-coverage skill (anthropics/financial-services), asks what growth the market is pricing in at the current price and whether that is reasonable given the company's trajectory. Market Cap Reasonableness follows it on the list. That check asks whether the total market capitalization makes sense given the company's size and its peers, and whether the company would be too large or too small relative to its industry.